**Which ID belongs in the action_urls path?**

*I'm new to user profiles in the Claude API. The path for creating an action link has a placeholder in it, and I assumed I'd put my workspace ID there. Is that right?*

No, the placeholder takes the user profile's ID. In the beta Create Action URL endpoint, `POST /v1/user_profiles/{user_profile_id}/action_urls`, the path parameter `user_profile_id` is a string that identifies the user profile the action is for. These IDs have the form `uprof_...`, so the prefix tells you whether you have the right kind of value.

A workspace ID has a separate place in the request: the optional `anthropic-workspace-id` header. The profile you name in the path is the one whose end customer the resulting link sends to the Verification Portal.